A developer who reroutes an ongoing chat to another Claude model, or moves it from the Claude API to another platform, might worry about paying for old reasoning that the new model cannot use. That cost does not arise: whatever the receiving model can't read is dropped by the API and left off the bill. The correct practice is therefore to forward the earlier reasoning exactly as it was received, without edits. That reasoning travels in the conversation's thinking blocks.